**Bringing Claude into a Slack channel where it isn't yet present**

Until Claude has been added to a channel, Claude Tag does no work in it. There are two quick ways to add it. One is to write a message that mentions `@Claude` and accept the prompt Slack shows. The other is a slash command, which has to be typed in the channel's own message box because Slack refuses it inside a thread:

```text
/invite @Claude
```